**Pull request description: add a Claude call to the C# console app**

*What changed.* The project now references the Anthropic SDK for C#. The package is called `Anthropic`, and it was added with:

```bash
dotnet add package Anthropic
```

`Program.cs` sends one question to Claude Opus 5.6 through the Messages API:

```csharp
using Anthropic;
using Anthropic.Models.Messages;

AnthropicClient client = new();

var parameters = new MessageCreateParams
{
    Model = "claude-opus-5-6",
    MaxTokens = 16000,
    Messages = [new UserMessageParam { Content = "What is the capital of France?" }]
};
var response = await client.Messages.Create(parameters);
Console.WriteLine(response);
```

The first `using` line supplies `AnthropicClient`. The second supplies the request types `MessageCreateParams` and `UserMessageParam`.

*Why the constructor is empty.* The default `new()` finds credentials in the environment: `ANTHROPIC_API_KEY`, `ANTHROPIC_AUTH_TOKEN`, or a profile created by `ant auth login`. That is the preferred form for local development, and it lets reviewers run the branch with whichever of the three they already have. The other form, `new() { ApiKey = ... }`, exists for cases where a specific key must be injected, which this app does not need. No key is hardcoded, and none should be under either form.

*What was removed after the first draft.* An earlier commit assigned `ApiKey` straight from an optional environment variable. Assigning `ApiKey` at all, even a null value, stops the client from reading an `ant auth login` profile, so teammates who use a profile lost their credentials. The property is now left unset. If a later change has to inject a key, it should fail loudly on a missing variable rather than assign null:

```csharp
ApiKey = Environment.GetEnvironmentVariable("MY_API_KEY") ?? throw new Exception("MY_API_KEY is not set")
```